**Less writing or faster writing**

The time a Claude API response spends being written can be reduced from two sides. Paying for fast mode through the `speed` field makes output come faster. Having Claude write fewer tokens shortens the same stretch without raising the bill, and the two levers for that are an output shape and a lower effort level. Someone asking about the paid option should hear about these as well. Quality must be checked on the eval for all three, since adding no cost doesn't make a change safe.